**I'm new to enterprise AI. If a company wants Claude to use its know-how, isn't it mostly a matter of connecting it to the document storage?**

Tribe AI CEO Jaclyn Rice Nelson argued that this misses the problem in many enterprises. In Anthropic's case study she said that in many of them the knowledge and the judgment are not documented at all, so a connection to stored files would not reach them. She contrasted two requests. The task is not "Hey Claude, go connect to my Google Drive." It is "Hey Claude, we need to capture what's in people's heads." Her example was a large privately held American company whose decision-making judgment had been coached individually until Tribe codified it in an app.